**Confirming that a new service reached Claude in Slack**

After an admin adds a connection for your Slack channel, you can verify the result by having Claude list what it can reach. Do this from a new thread, since a session that began before the change doesn't list the new service even when it's usable. Seeing the service in the reply means the fix worked. The message to send to Claude Tag is `@Claude what can you access from this channel?`